# Five misreadings about Claude Fable 5.1, corrected

**"Security review of source code gets blocked."** Looking for vulnerabilities in source code is permitted on Claude Fable 5.1. Its safety classifiers, the checks that can block a request, misfire less often than Claude Fable 5's did at launch. A harmless request is still blocked on occasion.

**"A whole-file rewrite means a wrong result."** Claude Fable 5.1 rewrites entire text files for small changes more readily than Claude Fable 5, but the file it produces is usually the same one a targeted edit would give. The loss is extra output tokens and time, and that loss doesn't apply when the file is short or most of it is changing.

**"If the model knows a tool's name, it can skip the search."** Anthropic's search-verification prompt for Claude Fable 5.1 takes the opposite view:

```text
This holds even when you have some background on it — partial background is exactly what makes an out-of-date answer sound authoritative, so familiarity is not a reason to skip the search.
```

**"The scope instruction bans testing."** Anthropic's instruction for limiting unrequested work lets Claude Fable 5.1 verify by any means, disposable scripts included. It limits only what is committed: tests go in when the task asks for them or the repository already keeps tests for that kind of change. Their size follows neighboring test files, at roughly one focused test for each stated behavior.

**"Limiting scope lets the model deliver less."** The same instruction ends by ruling that out:

```text
This is about extras only: implement every behavior the task asks for, completely.
```